**How many block types can carry code output?**

*Writing a switch statement over Claude API content blocks. For output from the code execution tool, is one case enough?*

Write two cases. Code execution, the server-side tool that lets Claude run code in a sandboxed container, can return output in either of these block types:

- `bash_code_execution_tool_result`, which includes a `return_code` that shows success or failure.
- `code_execution_tool_result`, which is possible when another tool in the same request names code execution in its `allowed_callers`.

That second condition can hold without any action from you, since `web_search_20260209` and later web search versions list code execution in `allowed_callers` by default.